Which credentials a program presents to Claude depends on the route it takes. When the route goes through a provider such as AWS, Google Cloud or Microsoft Azure, the program uses that platform's own credentials. The route itself is selected by weighing infrastructure, feature availability, compliance requirements and pricing preferences. One outcome of that weighing is access through a cloud platform, and the other is the first-party Claude API.